`anthropics/anthropic-sdk-rust` is the GitHub repository of the Anthropic Rust SDK, the beta async library for calling the Claude API from Rust, installed as the `anthropic` crate. Its address is https://github.com/anthropics/anthropic-sdk-rust. The repository's issue tracker accepts three kinds of input: questions about the SDK, bug reports and suggestions.